# Design note: wrapping archive operations from anthropic-sdk-go

A Go wrapper around the Anthropic Go SDK cannot give dreams, tunnels and tunnel certificates a generic create, read, update and delete interface. These three beta resources, represented by `anthropic.BetaDream`, `anthropic.BetaTunnel` and `anthropic.BetaTunnelCertificate`, each offer an `Archive` method, implemented as a POST to a path ending in `/archive`. The wrapper therefore exposes an archive operation and routes it by resource.

**Dreams.** `client.Beta.Dreams` consists of New, Get, List, Archive and Cancel, with Delete and Update both absent. `Archive(ctx, dreamID, anthropic.BetaDreamArchiveParams)` sends POST /v1/dreams/{dream_id}/archive. Cancelling is a separate call, `Cancel(ctx, dreamID, anthropic.BetaDreamCancelParams)`, which sends POST /v1/dreams/{dream_id}/cancel. The wrapper keeps them as two functions, each returning `*anthropic.BetaDream`.

**Tunnels.** `client.Beta.Tunnels` likewise lacks Delete and Update. `Archive(ctx, tunnelID, anthropic.BetaTunnelArchiveParams)` sends POST /v1/tunnels/{tunnel_id}/archive and returns `*anthropic.BetaTunnel`.

**Certificates.** `client.Beta.Tunnels.Certificates.Archive` sends POST /v1/tunnels/{tunnel_id}/certificates/{certificate_id}/archive with `anthropic.BetaTunnelCertificateArchiveParams`. Although the path begins with the tunnel, the string argument is `certificateID`. `Certificates.Get`, which takes `anthropic.BetaTunnelCertificateGetParams` and calls GET /v1/tunnels/{tunnel_id}/certificates/{certificate_id}, follows the same rule, and both return `*anthropic.BetaTunnelCertificate`. `Certificates.New` and `Certificates.List` differ, because their string argument is `tunnelID`. The wrapper names its own arguments after the SDK's to keep the two IDs apart.

```go
dream, err := client.Beta.Dreams.Archive(ctx, dreamID, dreamArchiveParams)
tunnel, err := client.Beta.Tunnels.Archive(ctx, tunnelID, tunnelArchiveParams)
cert, err := client.Beta.Tunnels.Certificates.Archive(ctx, certificateID, certArchiveParams)
```